A developer building an engineering-report generator has configurations that use Claude Fable and Claude Mythos models, and she must tell her manager how long each one should remain callable.

Anthropic lists six of these models as Active, meaning fully supported and recommended, each with a tentative retirement date. The Fable and Mythos models of the same version share a date:

- `claude-fable-5-2` and `claude-mythos-5-2`: not sooner than November 9, 2027
- `claude-fable-5-1` and `claude-mythos-5-1`: not sooner than September 1, 2027
- `claude-fable-5` and `claude-mythos-5`: not sooner than June 9, 2027

"Not sooner than" marks the earliest tentative point of retirement; it is not a scheduled shutdown. The 5-2 pair has the latest date. These dates hold on Anthropic-operated platforms such as the Claude API, while Amazon Bedrock and Claude Models on Google Cloud (Google managed) set their own.